**`ResultType` in MCP 2026-07-28**

`ResultType` is the Model Context Protocol (MCP) type that indicates what kind of `Result` object a client has received, so the client can determine how to parse the response. In version 2026-07-28 it is a union of two named literals and `string`. The literal `"complete"` means that the request completed successfully and the result contains the final content.

```typescript
ResultType: "complete" | "input_required" | string
```